Samir is preparing sample data for tests of streaming code in Anthropic's Rust SDK. He has five nearly identical test functions, one of which sets an environment variable, and he is unsure how to write a field that the server sometimes doesn't send.

The anthropic-sdk-rust `CLAUDE.md` says that fixtures, the sample data that tests use, are built from what the server sends, and that keys and IDs in them stay obviously fake. In a stream fixture, a key that the server omits is left out rather than set to `null`.

His five functions differ only in input, so they share one parameterized test. The case that sets an environment variable must restore it, because a test that changes an environment variable or other process state puts it back.